**Q: My MCP server has no idea how much work is left. Can I keep sending the same progress number as a heartbeat, or reset it for each phase?**

Neither is allowed. Model Context Protocol (MCP) version 2026-07-28 says the `progress` value in `notifications/progress` messages MUST increase with each notification, and that holds even when the total is unknown. Repeating a value or dropping back to zero for a new phase would break the rule.

An unknown total is handled separately: you may simply omit the `total` field. So a server that can't predict the amount of work can send `progress` values of 1, then 2, then 3 with no `total`, and use the optional `message` field to describe in human-readable words what is happening at that point.